Omar's onboarding tool at a bike-sharing startup asked the wrong person to join the company's Anthropic organization. He went looking for a way to edit the request, and autocomplete offered nothing for changing it.

What his tool made is an organization invite, a beta resource in the Anthropic TypeScript SDK, and `client.beta.organization.invites` has no `update` method. For a single invite there are two calls. `retrieve(inviteID)` sends GET /v1/organizations/invites/{invite_id} and returns a `BetaOrganizationInvite`. `delete(inviteID)` sends DELETE to the same path and returns an `InviteDeleteResponse`. Both accept the invite ID alone, with no params object after it.

```ts
const invite = await client.beta.organization.invites.retrieve(inviteID);
const deleted = await client.beta.organization.invites.delete(inviteID);
```

Omar retrieves the invite to check that he has the right one, deletes it, and makes a new one with `client.beta.organization.invites.create({ ...params })`. `client` is the SDK client.